Between the point where Workday routing has picked an agent and the point where Claude sends that agent a message, two rules apply in the Sana from Workday plugin. Related parts of a request are to be combined into a single message, and an agent write is to be confirmed with the user. Both instructions come from the plugin's `workday-agent-dialogue` skill.